**Packaging a file's text so that it answers the right call**

After reading a file that Claude asked to `view` with the text editor tool (`str_replace_based_edit_tool`, Claude Messages API), the application has two things to send: the text, and a reference to the call being answered. The text goes into `content` as one string. The reference is the `id` from Claude's `tool_use` block, copied into `tool_use_id`.

```json
{
  "type": "tool_result",
  "tool_use_id": "toolu_01A09q90qw90lq917835lq9",
  "content": "1: def is_prime(n):\n2:     \"\"\"Check if a number is prime.\"\"\"\n..."
}
```

The `type` value gives the block its name, `tool_result`.